Two widgets on a manufacturing company's adoption dashboard broke quietly on the same day. The table of spending per employee lost its email column, and the activity overview went empty. The company uses Claude Enterprise and had just upgraded its Anthropic SDK.

Both widgets draw on the Claude Enterprise Analytics API, reached through `client.beta.organization.analytics` with a scoped key that the primary owner creates in claude.ai. Newer SDK and CLI releases send API version `2026-10-21` by default, and that version removed two old response fields without raising an error.

In per-user usage and cost reports, read `actor.email_address` where the code used `actor.email`. In activity summaries, read `data` where the code used `summaries`. With those two lookups changed, both widgets have their values back.